The usage and cost endpoints available in Claude Enterprise are also offered to organizations on Claude for Government. As of the Dec 17, 2026 changelog announcement, they come through a beta interface that an admin can turn on under Settings > Config. That interface, matching Claude Enterprise's usage and cost endpoints, is the Claude for Government Analytics API.